Only what the current review needs goes into the brief that Claude prepares on a client's alternative investments; other client details are left out. Client data is to be treated as confidential, and the brief's file holds that data. The instruction appears among the Important Notes of the alts-brief skill, which belongs to the Claude for Financial Advisors plugin that Anthropic publishes for Claude Cowork.